**Q: I left the commit SHA off some automatic entries in `allowedPluginMarketplaces`, expecting that they wouldn't install without one. Does that still hold?**

It doesn't for certain entries. Claude Desktop v19.9903.0 (2026-12-10) changed `allowedPluginMarketplaces`, a setting for third-party (3P) deployments. Automatic entries on your organization's own server, and automatic entries for four of Anthropic's marketplaces, began installing without a commit SHA and following the newest version. To keep one of those entries off, administrators had to set its `installationPreference` to `available` before computers updated. If part of your fleet hasn't updated yet, go through the automatic entries that lack a SHA and set `available` on each one that you want kept off.